**Sealed Safety Data storage does not always switch at once**

The **Sealed Safety Data storage** setting of Enterprise Frontier Safeguards (EFS, beta on Claude Platform) points encrypted prompts, responses and model reasoning at your bucket, but only after the selection takes effect. Before that, the data might go to Anthropic-managed storage, including from a new workspace or an organization with Legacy Zero Data Retention (ZDR). An existing **Legacy ZDR** workspace receiving its first bucket is the exception. Limit traffic to test requests without sensitive data until 10 minutes after the first new object shows up under `slab/` or `safeguards-data/slab/` in the bucket.